A managing partner is drafting a memo to persuade skeptical colleagues to try an AI tool for document work. He thinks remarks from fellow practitioners will carry more weight than a feature list.

Anthropic's guide "Building effective AI agents" quotes customers of CoCounsel, the Thomson Reuters product for legal and tax professionals that is powered by Claude in Amazon Bedrock. Customers said they "can easily see it cutting the time in half, maybe even more." They called CoCounsel's efficiency "staggering." They also said it frees professionals to "focus on higher-level, more strategic work."

In his memo, the partner should attribute these words to CoCounsel customers. The remark about halving the time is what customers said they could see happening, so he should quote it as their expectation and avoid presenting it as a measured result.